# Questions and answers: Claude and software development at Atlassian

These answers draw on Anthropic's case study of Atlassian, the maker of Jira and Confluence.

**Which Atlassian product gives developers access to Claude?**
Rovo CLI is Atlassian's primary developer AI experience, and Claude powers it.

**What coding work does Claude do for Atlassian's customers?**
Many of those customers are software and IT teams. Claude handles their code review and code generation, which often calls for reading across large repositories.

**Can a customer delegate a whole ticket?**
Some customers do. They hand a Jira ticket straight to a Claude-powered agent, which picks up the work and carries it out.

**Does Atlassian use Claude for its own engineering?**
It does. Inside the company the same kind of work runs on Claude Code, which is used heavily across engineering.

**Is Claude Code limited to engineers at Atlassian?**
A pilot, described as recent in the case study, extended Claude Code to non-technical teams. The participants included product managers and designers, who did three things with it: they built prototypes, committed small code changes and created custom internal apps.

**How do the customer-facing and internal uses differ?**
Customers get Claude through Atlassian's products and agents, such as Rovo CLI or an agent that takes a Jira ticket. Atlassian's engineers, and the non-technical staff in the pilot, use Claude Code for the company's internal work.